**`user_message_uuid` in the TypeScript Agent SDK**

`user_message_uuid` is a field that Claude Code sets on `SDKResultMessage` and on certain reply frames in the TypeScript Agent SDK (`@anthropic-ai/claude-agent-sdk`). It holds the `uuid` of the `SDKUserMessage` that the current turn is answering, which lets an application pair a reply with the message it sent. The `uuid` field on a user message is optional, and Claude Code echoes it only when the message has one, so set it on every message you plan to match.

```typescript
function answers(result: { user_message_uuid?: string }, sentUuid: string) {
  return result.user_message_uuid === sentUuid;
}
```